A builder in Tokyo, another in Mumbai and a third in Melbourne all work with an identical Claude, according to Anthropic's event description, yet the things built in those cities look completely different from one another. That contrast between one unchanging model and three unlike results was the starting point for a conversation on the Code with Claude agenda. Anthropic listed it under the title "Same model, three different worlds: Japan, India, Australia".